**Q: I'm new to the anthropics/anthropic-sdk-typescript repository and noticed a directory called `ecosystem-tests/`. What is it for?**

It holds the ecosystem tests for the Anthropic SDK for TypeScript, the package published as `@anthropic-ai/sdk`. These tests take the SDK as an `npm pack` tarball and install it into a set of small projects. Each project then runs against `mock-server.mjs`, a local mock server.

The purpose is to check what users actually get once the package is installed. The small projects cover different runtimes, module systems, TypeScript configs, package managers and bundlers. To build the SDK, pack it and run every project, use this command:

```sh
pnpm test:ecosystem
```